Three things pile up at once in a 3D printing shop's order agent. Claude's response calls the slow `slice_model` tool, it holds an `mcp_tool_use` block (an MCP connector call) with no result, and an earlier price estimate has just finished. The developer wonders how many messages this takes.

With async tools on the Claude Messages API, it takes one. When `stop_reason` is `tool_use`, the application answers the response's `tool_use` blocks in a single `user` message, even with a server tool or MCP connector call unfinished. A first result can be a running result, marked `status: "running"`, and late results (outcomes of earlier async calls) can join it:

```json
{
  "role": "user",
  "content": [
    { "type": "tool_result", "tool_use_id": "toolu_02", "status": "running", "content": "Slicing started" },
    { "type": "tool_result", "tool_use_id": "toolu_01", "content": "Estimate: 14 hours of print time" }
  ]
}
```

The message holds only `tool_result` blocks, and the API runs the MCP connector call when this request arrives.